**Q: Remote Control in Claude Code worked last week and now it's refusing me with something about policy and devices. Can my company actually control this?**

Yes, in two ways. An organization's policy can block Remote Control, which produces `Remote Control is disabled by your organization's policy` or `Remote Control was turned off by your organization's policy`. It can also require Trusted Devices, a setup in which a device must be enrolled to use Remote Control. An unenrolled device gets `Your organization requires Trusted Devices for Remote Control, but this device is not enrolled`.

If the message reads `Trusted devices now required — run /remote-control to start a new session`, do what it says and start a fresh session:

```
/remote-control
```